An empty Access Transparency feed carries a narrow meaning: no human at Anthropic has viewed the organization's covered content, such as prompts and responses sent through the Claude Messages API. It says nothing about machines. Anthropic's automated safety systems and classifiers still process that content during normal operation without generating `anthropic_access` events. When reading the Compliance API Activity Feed, also allow for delivery time, since an event can arrive up to 2 business days after the access it records.